`/ip-legal:fto-triage`, a skill in Anthropic's claude-for-legal ip-legal plugin that takes a first look at potentially blocking patents, gives non-lawyer users the complete analysis. Its instruction to Claude reads: "Deliver the full triage memo alongside the brief. Do not withhold the analysis." The brief is the 1-page summary prepared for the user to bring to an attorney. Claude also flags that the triage itself is a privileged research document and that it should not be forwarded to non-attorney third parties.